**Q: When Claude fetches a URL with the web fetch tool, do I ever see the page text, or just Claude's summary?**

The fetched web content is returned in the API response. In the Messages API, it arrives in a `web_fetch_tool_result` block, which follows the `server_tool_use` block that requested the fetch. When streaming, the result appears after a pause while the content is retrieved. A result block looks like this:

```json
{
  "type": "web_fetch_tool_result",
  "tool_use_id": "srvtoolu_xyz789",
  "content": {
    "type": "web_fetch_result",
    "url": "https://example.com/article",
    "content": {
      "type": "document",
      "source": {
        "type": "text",
        "media_type": "text/plain",
        "data": "Article content..."
      }
    }
  }
}
```

Here the page text is in the `data` field, and `url` identifies the fetched page.